Exporting only the relevant part of a Claude Managed Agents session as JSON is possible in the Console, because a copy or download is filtered whenever a filter is active. A Developer or Admin, the only roles with access, types an ID, a type, a tool name or some text, and presses Enter to move from match to match. The control is the **Filter events** box on the session viewer's transcript, which groups thinking, tool calls (inputs and results) and streaming text by model request.